Halfway through a long Slack thread about a checkout bug, a florist-network developer realizes Claude is working from the wrong repository and removes it. A moment later she can't tell whether the open session has noticed.

She made the change with Update Bundle Repositories in the Claude Tag API, a beta available only to Claude Enterprise organizations. It edits the repository lists of a Bundle, the access attached to a Slack channel or workspace. Such an update does reach running sessions, but not immediately, so a check made right after the request may not reflect it yet.

Removal has a second limit: a running session keeps whatever it already copied from the repository. She should assume that the files this session pulled earlier are still available to it after the update arrives.